**Q: I assumed Claude only auto-disables a skill after someone edits it. But we have an event for a skill nobody touched. What's going on?**

An edit is only one possible cause. The `reason` field on a `claude_skill_auto_disabled` activity in the Claude Compliance API feed (GET `/v1/compliance/activities`) has three values:

- "content_changed": a change to the skill was saved or attempted, or the skill was scanned again, and it could not be confirmed as still eligible to be on automatically.
- "auto_enable_reverted": Anthropic switched off skills that had been turned on automatically, and this was not a response to any change in this skill.
- "unspecified".

An untouched skill could therefore show "auto_enable_reverted", or "content_changed" after a rescan.